**A cache miss on deployment day that needs no fix**

Right after a release that moves a Claude Sonnet 4.6 integration off its thinking budget, the opening request finds nothing in the cache. No bug is behind it. The release swapped extended thinking's `budget_tokens` for adaptive thinking with `output_config.effort`, so the request no longer matches what was cached under the earlier configuration. The Claude API's prompt cache counts thinking settings as a piece of the cached prompt, which makes that first miss an expected part of the switch.